Three connectors are turned on in Claude's own connector settings rather than declared by Anthropic's manufacturing plugin: Microsoft 365 (for documents, mail and the export folder), Oracle NetSuite and Infor M3. A fourth, Autodesk Fusion, is the single entry that the plugin declares in its `.mcp.json`. Together these make up the four connectors that Claude for Manufacturing works with.